# Decision Guide: Matching a Hiring Question to the `recruiting-pipeline` Skill

The HR plugin in Anthropic's anthropics/knowledge-work-plugins repository includes a skill named `recruiting-pipeline`, which gives Claude a set of hiring stages and metrics. This guide pairs common questions with the relevant part of the skill.

**Does the skill apply to my conversation?** It does when the talk turns to sourcing, screening, interviewing or extending offers. The skill's description also lists explicit triggers: "hiring status", "how many candidates", "candidate pipeline" and "recruiting update".

**How long does each step take?** Look at pipeline velocity, which the skill defines as days per stage.

**Where do candidates fall away?** Conversion rates address this, because they measure stage-to-stage drop-off.

**Which channels are yielding results?** The matching metric is source effectiveness, defined as which channels produce hires.

**We are ready to extend an offer. What is the work now?** The candidate is at the Offer stage, where the key actions are the comp (compensation) package and negotiation.

**The candidate said yes. What follows?** That is the Accepted stage, and its key action is the transition to onboarding.

**Is an applicant tracking system (ATS) connected?** When one is, the skill instructs Claude to do three things: pull candidate data automatically, update statuses, and track pipeline metrics in real time. For teams with no such connection, the plugin's README states that the plugin works standalone with the user's input.